Taking a design further works in two ways in Claude Desktop on third-party (3P), and both apply to designs only, never to decks. From version 20.10192.0, a user can send the design to some other apps. A user who wants Claude to build the design, and who has Code sessions on the computer, can get the **Code** tab opened with a prompt for that job by opening the design's menu and clicking **Hand off to Claude Code**.